**Storage field names for EFS in Go, Java, PHP and C#**

*Go developer. Plan: attach the bucket in one Admin API call, then disable Human Review in a second. What are the fields called?*

Combine those into a single call. To turn on Enterprise Frontier Safeguards (EFS) for an existing workspace with the Claude Platform Admin API, send one request that both attaches the bucket and turns off Anthropic Human Review. Anthropic can refuse a bucket attachment while Human Review is on. Name the same bucket in both storage fields, `safeguards_storage` and `transcripts_storage`. In Go and C#, they are spelled `SafeguardsStorage` and `TranscriptsStorage`. Java and PHP use `safeguardsStorage` and `transcriptsStorage`.